**Q: What data feeds Travis Bryant's Friday forecast in Claude Cowork, and how much time does it save?**

Travis Bryant, who runs US mid-market go-to-market at Anthropic, says the Friday forecast saves him about three hours per week. It is a scheduled skill in Claude Cowork that draws on three kinds of input:

- opportunity records and submitted commits from Salesforce's Forecast tab
- token spend from BigQuery
- notes from a handful of internal documents

The skill assembles these into a single-page web report in the format that Anthropic's sales leadership wants to read.